# Questions and answers for plugin marketplace maintainers on Claude Desktop

**Our git marketplace is pinned to a commit. Why did Claude Desktop fetch it again?**
Version 18.19841.1 (2026-12-01) changed how git repositories in `allowedPluginMarketplaces` are handled. The app started replacing each symbolic link with a copy of the link's target, and it fetched each such marketplace again after the update. A pinned commit did not prevent that fetch.

**Which repository layouts cause a plugin to be dropped?**
A plugin is left out when its folder or its manifest is a submodule, or a link that the app cannot copy. The repair has two steps in order: put real files in place of the submodule or link, then update the pin.

**Do plugins update by themselves in Code?**
In v7.37095.0 (2026-11-24), local Code sessions began to update plugins automatically, for marketplaces that have auto-update on in Claude Code.

**How can an administrator stop those automatic updates?**
Three managed keys each stop them:

| Key | Value that stops plugin updates |
| - | - |
| `disableAutoUpdates` | `true` |
| `disableNonessentialTelemetry` | `true` |
| `userPluginMarketplacesEnabled` | `false` |

There is an exception. If Claude Code's own settings allow the updates, these keys do not stop them.

**Is the skill scanning key still Beta?**
No. `skillScanningEnabled` lost its Beta mark in v18.19841.1. That release did not change the key's default, so a deployment that leaves it unset gets the same default as before.